**Can I set server-side compaction to fire at 20,000 tokens? And is the threshold the only setting?**

No on both counts. Server-side compaction is the Claude API beta (`compact-2026-01-12`) that summarizes a conversation inside the API, configured as a `compact_20260112` edit in `context_management`. Its trigger threshold has a floor of 50,000 tokens, so 20,000 is too low. The lowest permitted edit looks like this in TypeScript:

```typescript
{ type: "compact_20260112", trigger: { type: "input_tokens", value: 50_000 } }
```

Larger values such as `100_000` are fine. Besides the trigger, compaction offers further options, among them `pause_after_compaction` and custom `instructions`.